**Which Claude Desktop release bundled Claude Code CLI 2.1.255**

Version 2.1.255 of the Claude Code CLI became the copy bundled with Claude Desktop on 2026-08-30. Someone matching a desktop install to its included command-line version can trace that number to a release whose Code, Cowork and third-party (3P) areas had nothing user-facing to report. That release was Claude Desktop v1.40609.1.